**One match among the rebuilt hashes is enough**

When a developer checks a served event against the beta Access Transparency transparency log on the Claude Platform, several entries may be rebuilt, and the inclusion proof has to match just one of their hashes. With versions `0x01` and `0x02`, an event with no optional string gets both rebuilds. One serving the optional `user_profile_id` as a string gets only `0x02`, since a version lacking that field must not be tried. The approach fills a gap: neither feed responses nor proof endpoints disclose the schema, and only entry bundle bytes reveal it. That schema is the leaf version.